**We already run AWS Identity Center. Where does it plug in for Claude on Bedrock?**

*I'd rather not hand out separate credentials to each engineer.*

It plugs into the trust policy of an IAM role. Claude in Amazon Bedrock supports IAM assumed roles for identity-federated access, and the identity provider can be SAML, OIDC or AWS Identity Center.

An administrator creates an IAM role scoped to your Claude models and names the identity provider in the role's trust policy. Engineers sign in through that provider and assume the role, which gives them temporary credentials for signing requests to the `bedrock-mantle` endpoint. Plan around the session limit: an assumed-role session lasts 12 hours at most.